The author of a command-line tool that generates release notes needs to know when to stop listening to the agent and return to the shell prompt. A first attempt waits a fixed number of seconds, which is either too short or wastefully long.

Claude Managed Agents reports the answer on the session's event stream. A consuming loop has two exit conditions. The first is a `session.status_terminated` event. The second is a `session.status_idle` event whose `stop_reason.type` is anything other than `requires_action`. In the TypeScript SDK:

```ts
const stream = await client.beta.sessions.events.stream(session.id)

for await (const event of stream) {
  if (event.type === 'session.status_terminated') break
  if (event.type === 'session.status_idle' && event.stop_reason.type !== 'requires_action') break
}
```

An idle event whose stop reason is `requires_action` doesn't end the loop, so the tool keeps reading in that case. These two checks replace the timer.